**True or false: five claims about Enterprise Frontier Safeguards**

Each statement below concerns Enterprise Frontier Safeguards (EFS), which is in beta and configured in the Claude Console.

**1. "Any organization can get EFS and offer it in a product."** False. Only eligible organizations qualify, so one that Anthropic hasn't approved applies first, and one with HIPAA readiness turned on can't get EFS. Offering EFS to customers needs Anthropic's approval of the company. Without that approval, it is for internal use only.

**2. "Changing retention settings later clears stored requests."** False. Once an organization has access, workspaces configured to retain data may keep copies of API requests and responses, whether in Anthropic-managed storage or the organization's own bucket. Reconfiguring workspace or organization settings leaves existing copies in place.

**3. "Our team can't always read those copies."** True. Reading a copy requires either connecting **Safety Case and Transcript storage** or Anthropic flagging the copy for your review.

**4. "The Compliance API climbs the organization tree."** False. This activity-recording API turns on with the EFS terms, but when a Claude Console organization has a parent organization, it spreads neither to the parent nor to the parent's other organizations.

**5. "Only turning on EFS activates Access Transparency."** False. Access Transparency, which permanently records Anthropic personnel access to the data it covers, turns on one workspace at a time. On Claude Platform and Claude Models on Google Cloud (Anthropic managed), turning on EFS, attaching a customer-managed key, or turning off Anthropic Human Review each activates it. On Claude Platform on AWS, turning on EFS or attaching such a key does. Companies offering EFS to customers have different rules solely in the organization carrying customer traffic.